**Surely the Claude Console would warn me if I connected too many storage buckets for Enterprise Frontier Safeguards?**

It won't, and that's the risk. Anthropic limits both the number of customer-owned storage buckets and the number of workspaces for Enterprise Frontier Safeguards (EFS), which is in beta. Customer-owned storage keeps a workspace's Sealed Safety Data in a bucket in your own cloud account. If you exceed either limit, data doesn't arrive in your bucket, and the Claude Console displays no error.

Talk to your Anthropic account team ahead of time if you want more than one Google Cloud Storage bucket or many workspaces. Have that conversation before you select the bucket in the Claude Console or attach it through the Admin API.